Panic at an audiobook studio: a teammate rewrote the instructions of the assistant that prepares narration scripts, and the lead developer fears last week's carefully tuned setup is gone for good.

Nothing was lost, because the assistant is an agent in Claude Managed Agents, where an agent (the stored model, system prompt and tools) has an append-only history. Version numbers are sequential integers starting at 1. Each `POST /v1/agents/{id}` that changes the agent adds the next number as a new immutable version. If last week's setup was version 4, the teammate's rewrite became version 5 and version 4 is untouched.

The same rule works in the other direction: no past version can be edited. A correction to the wording used in version 4 has to go out as another update, which here produces version 6.